**Is computer use available on Claude Team and Enterprise plans yet, or is it still something we have to wait for?**

Anthropic's Claude changelog announced on November 20, 2026 that computer use was rolling out gradually in beta to Team and Enterprise plans. Computer use is the feature that lets Claude take screenshots and work in desktop apps that a member has approved. Because the rollout was described as gradual, organizations should not assume that it arrived everywhere on the announcement date. It also does not switch on automatically: the feature stays off until an Owner or Primary Owner turns it on for the organization.